**How many times does a schema get validated with Claude structured outputs in Java? Once on the server, I assume.**

Twice, by default. The first check is local: when you call `outputConfig(Class<T>)`, the Claude Java SDK derives a JSON schema from your class and validates it on your side, without sending a request. The second is remote: the Claude API validates the schema when your request reaches it.

These two checks can disagree. An outdated SDK version might reject a schema locally even though the API's remote validation would accept it. If you hit that kind of compatibility issue, pass `JsonSchemaLocalValidation.NO` to `outputConfig` to disable the local check, and the API's validation still applies.